**We're rewriting a Java service in Rust, including the part that lists members through Anthropic's Admin API. How much of the call survives?**

The accessor chain carries over unchanged. In both SDKs each step is a method call: `client.beta().organization().users().list(...)`. Two things differ, namely how you construct the params and how the auto-paging method is spelled.

| | Java | Rust |
| --- | --- | --- |
| Params | `UserListParams.builder().limit(10).build()` | `UserListParams::new().limit(10)` |
| Walk all pages | `.autoPager()` | `.auto_pager()` |

Java uses a builder that ends in `.build()`, whereas Rust chains `.limit(10)` onto `UserListParams::new()`. On the Rust side, add the crate with `cargo add anthropic --features admin` to enable the Admin API, and remember that `.await` on the list call returns one page only.